**How do Claude request spans reach a tracing backend?**

A console exporter, such as Python's `ConsoleSpanExporter`, prints the Anthropic SDK's spans where your program runs. To view those spans in an observability platform, nested in your own traces, change the exporter that your tracer provider (the OpenTelemetry object that creates spans) passes them to. The replacement is an OTLP exporter configured to point to that platform. For the steps in your language, follow the OpenTelemetry project's exporter docs, or its SDK configuration docs for Java.